**Questions and answers about Invesco for Advisors**

*What is Invesco for Advisors?*
It is a plugin that can be added to Claude. The Claude marketplace lists it at claude.com/marketplace/plugins/invesco-for-advisors and describes it as tools to help solve investing and business challenges.

*How many tools does the plugin provide?*
Three tools are listed for it. Their exact names are `get_models`, `get_model_positions` and `get_referral_script`.

*What does Invesco say its purpose is?*
In the listing, Invesco writes: "We exist to help you and your clients succeed by solving investing problems." The people it aims to help are therefore both the advisors who read the listing and the clients those advisors serve.

*Which problems does Invesco have in mind?*
Invesco gives four examples of what solving investing problems can mean. The first is making better-informed portfolio decisions. The second is finding clearer ways to navigate changing markets. The third is strengthening client conversations and relationships. The fourth is bringing practical thinking to the challenges of building a successful practice.

*Are all four examples about investments?*
They are not. Portfolio decisions and changing markets concern the investments themselves. Client conversations and relationships concern the advisor's dealings with the people they serve, and building a successful practice concerns the advisor's own business. Invesco places all four under the heading of investing problems.

*Whose statements are these?*
The statement of purpose and the four examples are Invesco's. The listing is written in Invesco's voice, using "we" for Invesco and "you" for the advisor.